Project tags is a feature of Claude that Anthropic announced as generally available in an entry in the Claude changelog. The availability applies to eligible Claude Enterprise organizations, and the entry lists the product as Claude and the account type as Enterprise. The feature attaches codes that an organization already uses to projects, chats, and sessions, and it shows most of their spend by tag.